A study start-up manager must shortlist hospitals for a new immunotherapy study. So far her list comes from colleagues' memories and old email threads, and she can't tell who is really running studies in that field.

The `search_investigators` tool, part of Claude's ClinicalTrials.gov connector for the NIH/NLM trial registry, is built for site selection and investigator verification. It identifies principal investigators and research sites conducting trials in a specific therapeutic area. The results include investigator names, roles, institutional affiliations, facility locations and the associated trial information.

With ClinicalTrials.gov connected in Claude (Settings > Connectors for an individual user), she asks: "Find principal investigators at academic medical centers conducting immunotherapy trials". She can then check each name her colleagues suggested against the roles, affiliations and trials that come back.